**The `user.tool_confirmation` event: `result` and `deny_message`**

`user.tool_confirmation` is a Managed Agents session event (beta, Claude API) that approves or denies a pending tool execution. Its `result` field is either `"allow"` or `"deny"`. An optional `deny_message`, with a maximum length of 10000, gives context for a denial and is only allowed when `result` is `"deny"`. A denial, as returned in a session's events:

```json
{
  "type": "user.tool_confirmation",
  "id": "<event id>",
  "tool_use_id": "<tool use event id>",
  "result": "deny",
  "deny_message": "Use the staging database instead."
}
```